# How to check in-app AWS sign-in with Test connection

Claude Desktop on 3P has a **Test connection** button that probes a deployment's link to Amazon Bedrock. These steps apply when the credential is in-app AWS sign-in, the approach in which users authenticate through IAM Identity Center from the app.

1. **Put at least one model in the Models list.** The test sends its request to a model from that list, and this credential type cannot discover models automatically.
2. **Click Test connection.** If the AWS sign-in has not been done yet, the test completes it first.
3. **Compare the verification code during sign-in.** AWS sign-in is an OAuth device-authorization flow against your IAM Identity Center's OIDC endpoint. The system browser opens the AWS access portal, and Claude Desktop shows a short code so that you can confirm the browser prompt matches the app that asked for it.
4. **Sign in at your identity provider.** Identity Center passes you to the provider your organization configured, whether that is Okta, Google Workspace, Entra ID, or the Identity Center built-in directory.
5. **Let the probe run.** After sign-in, the app sends a short test request to the model through its Claude Code runtime.

The test needs that runtime to be present. If the app is still downloading it, the test reports that it cannot run. Wait a moment, then click the button again.

The button behaves the same way with a named AWS profile (`inferenceBedrockProfile`): it needs a model in the list, completes sign-in when necessary, and cannot run until the runtime download has finished.